**Cutting time and cost in a Claude Fable 5 pipeline: two levers**

Suppose a documentation pipeline built on Claude Fable 5 finishes correctly each night but takes longer than it needs to. Two parts of the setup deserve attention.

**Lever one: effort.** This setting is the main control over how intelligence is traded against latency and cost. Start from `high`, the recommended default for most tasks, and then sort the pipeline's stages:

1. Reserve `xhigh` for any stage that is among your most capability-sensitive workloads.
2. Move routine stages, such as fixing link text, to `medium` or `low`. Lower settings on Claude Fable 5 still perform well and often beat the `xhigh` performance of prior models.
3. Lower the effort of a stage when it completes its task but runs longer than necessary.
4. Lower it as well when you want a quicker, more interactive working style, for example when a writer is chatting with the agent about a draft.

**Lever two: the shape of delegation.** If an orchestrator (the agent coordinating the job) hands chapters to subagents and waits for each one to return, the waiting is built into the design. Prefer asynchronous communication between the orchestrator and its subagents over that blocking pattern. Also consider how long each subagent lives. A subagent that keeps its context from one subtask to the next saves time and cost through cache reads, and long-lived subagents avoid a bottleneck on the slowest one. The price of a cache read differs by model, so any savings estimate has to use the rate for the model that is running.